**Q: My team lead asked for a list of the new pieces we'd have to set up to self-host the sandbox for Claude Managed Agents. What goes on it?**

Three items are new when you switch Claude Managed Agents (beta) from a cloud environment to a self-hosted sandbox:

1. A `self_hosted` environment, whose ID you reference in new sessions and deployments.
2. An environment key, which you generate in the Claude Console and which the worker authenticates with.
3. A worker, the program you run to carry out the agent's bash and file tool calls on your machines.

Drop the second item if you are on Claude Platform on AWS or Claude Models on Google Cloud (Anthropic managed). The worker on those platforms uses the platform's credentials and no environment key. Your existing agent stays as it is.